The event `claude_plugin_archive_accessed` is the only Compliance API Activity Feed record of a read through the Claude Enterprise Plugins API. It is emitted when the archive of a member-owned plugin is downloaded. A record is not guaranteed, so the absence of this event does not prove that no download took place. Other reads through the API, such as listing plugins or looking up a version, are not recorded.